**Recommendations and spend limits in smart reports**

Besides listing suggestions, the Recommendations section of a Claude Enterprise smart report identifies people whose work is being held back by their spend limit. You can raise their limit directly from the report when two conditions are both met: you have billing permission, and you're using the report's attributed view. Attribution to named users depends on the organization's "Allow attribution to individual users" toggle, which is off by default.